A truncation notice is a short line appended to Claude's text so the reader knows it is incomplete and why. With the Messages API, choose the wording from `stop_reason`: `max_tokens` points to the request's token limit, and `model_context_window_exceeded` points to the model's context window. The second value can come from Claude 4.5 and later models; earlier models need the `model-context-window-exceeded-2025-08-26` beta header. In Python:

```python
text = next((block.text for block in response.content if block.type == "text"), "")
if response.stop_reason == "max_tokens":
    note = "[Response truncated due to max_tokens limit]"
    text = f"{text}\n\n{note}"
elif response.stop_reason == "model_context_window_exceeded":
    note = "[Response truncated due to context window limit]"
    text = f"{text}\n\n{note}"
```